**Q: I used to start Claude's reply myself to force a format and cut the intro sentence. `claude-opus-5-6` rejects that. What's the replacement, and is it equally reliable?**

That technique, a prefill, returns a 400 error on every model other than Claude 4.5 and earlier ones. Make the last entry in `messages` a `user` message and move the guidance into the system prompt, which is the Messages API's `system` field. Describe the output format there, or ask for a direct answer to get rid of the preamble. In Python:

```python
message = anthropic.Anthropic().messages.create(
    model="claude-opus-5-6",
    max_tokens=1024,
    system="Answer directly, with no preamble.",
    messages=[{"role": "user", "content": "Can you describe LLMs to me?"}],
)
```

The guarantee is weaker. A prefill fixed the opening, and an instruction doesn't, so have your code check the text that comes back. For schema-bound JSON, use structured outputs.